Interpreting a limit or a spend figure from the Anthropic Terraform provider requires knowing which money it is counted in. For rows of the `anthropic_effective_spend_limits` data source, both `amount` and `period_to_date_spend` are expressed in the organization's billing currency, in its minor unit (cents for USD). The row identifies that billing currency by its ISO 4217 code in the attribute `items.currency`.

```hcl
data "anthropic_effective_spend_limits" "report" {}

output "spend_with_unit" {
  value = [for r in data.anthropic_effective_spend_limits.report.items : "${r.period_to_date_spend} ${r.currency}"]
}
```